"Harness" and "generated app" are two terms that Anthropic's archived riv2025-long-horizon-coding-agent-demo repository defines in its ONBOARDING.md. The harness is the repository's own codebase, meaning the system that runs the autonomous coding agent, and it is not the app being built. The generated app is the code that the agent writes, which in this demo is called Canopy. That code lives on the `agent-runtime` Git branch.